Task design operates at two levels when an eval for a Claude API application is audited. At the level of a single case, it examines what is being asked and what counts as a correct answer. At the level of the whole set, it examines whether the cases together can distinguish between the systems being compared, such as two models, two prompts or two configurations. It is the group of eval health checks devoted to the cases themselves.